On receiving `memory_store.deleted` from Claude Managed Agents, treat the store, its memories and its memory versions as all gone. The deletion cascades to everything in the store, and Anthropic sends no per-memory webhook for the items removed. This one event is the whole signal. It also fires when the store had already been archived, and it leaves no object to fetch, so the handler acts on the event as final.